While reviewing a pull request, a team lead at a game studio sees that a teammate wants to send an extra beta flag when Terraform fetches the agents' credential store. She asks whether adding that flag would push out the ones already being sent.

It would not. The `anthropic_beta_vault` data source in the Anthropic Terraform provider (public beta) retrieves a vault, which stores credentials for agents to use during sessions. Its one optional argument is `betas`, a List of String. Those values go into the `anthropic-beta` header in addition to two other things: `managed-agents-2026-04-01`, which is always sent, and the provider's own `betas`.

```hcl
variable "vault_id" {
  type = string
}

variable "extra_betas" {
  type = list(string)
}

data "anthropic_beta_vault" "studio" {
  vault_id = var.vault_id
  betas    = var.extra_betas
}
```

Her teammate need not list `managed-agents-2026-04-01`, since it is sent even when `betas` is omitted.